**Q: I turned off "Claude Design [standalone]" in a custom role on our Claude Enterprise plan, but members are still creating designs in their chats. Is the toggle broken?**

The toggle is working, but it controls something else. "Claude Design [standalone]" only lets members move or download projects from the standalone version of Claude Design, which closed on December 14, 2026. It has no effect on Claude Design in conversations or in the Artifacts tab.

Design creation in those places has its own capability, called Design, found under Artifacts. To stop members from creating designs there, turn Design off in every custom role they hold, since any one role granting it gives them access. Keep the standalone capability on for people who still need to move or download their old projects.